A yoga studio's developer wants members to open the studio's iPhone or Android app, tap a class on the timetable, and land in the live Zoom session. This matches the customer-facing mobile attendee app scenario in the React Native Meeting SDK reference of the partner-built Zoom plugin, found in Anthropic's knowledge-work-plugins repository. In that scenario the user opens the iOS or Android app and joins meetings from an in-app schedule.

The work splits between server and app. The studio's backend supplies a short-lived Meeting SDK JWT, a signed token. The app then calls `joinMeeting`, passing the meeting number. It also passes the passcode, but only when the meeting requires one. For the studio, each class on the timetable needs its meeting number available to the app, plus a passcode for any class that is protected by one.